Starting a session for an MCP-enabled agent in Claude Managed Agents can settle four things in one Go request: which existing agent runs, which environment is used, which vaults supply the credentials for the MCP servers, and the async tools setting. In that order, they map to `Agent`, `EnvironmentID`, `VaultIDs` and `AsyncTools`. All four are fields of the beta struct `anthropic.BetaSessionNewParams`, which is passed to `client.Beta.Sessions.New`.

```go
params := anthropic.BetaSessionNewParams{
    Agent:         anthropic.BetaSessionNewParamsAgentUnion{OfString: anthropic.String(agent.ID)},
    EnvironmentID: environment.ID,
    VaultIDs:      []string{vault.ID},
    AsyncTools: anthropic.BetaManagedAgentsSessionAsyncToolsParamsUnion{
        OfEnabled: &anthropic.BetaManagedAgentsSessionAsyncToolsEnabledParams{},
    },
}
session, err := client.Beta.Sessions.New(ctx, params)
```